**Q: We send Claude the same giant document with every user question, and it's slow and expensive. Does prompt size actually matter for that?**

It does. Larger prompts to Claude cost more money and take longer to process, so attaching a huge document to each question affects both your spending and your response times. Retrieval Augmented Generation (RAG) shrinks the prompt: you divide the document into chunks in advance, and each request includes only the chunks relevant to the question being asked. Those smaller prompts mean faster processing and lower costs. In exchange, you have to build a chunking step and a search mechanism, an investment that pays off when you want faster responses or are managing costs across many queries.